A missing "Share" button for skills on a Claude Team or Enterprise plan is a reason to check with your organization owner. The button shows only once an owner has turned on at least one sharing toggle under Organization settings > Plugins & skills, "Policy" tab, and custom roles must also include Share skills with groups. Group sharing (Enterprise only) is off by default. HIPAA-ready or otherwise regulated organizations start with skills and sharing disabled until an admin enables them. Team plans, and Enterprise plans with no skills preference set, have the Skill sharing toggle on by default.